A data engineer is designing a reporting table for the add-ons in her organization. Two columns should accept only a fixed set of strings, one for the kind of owner and one for reach, and she wants the allowed values to match the API exactly.

The beta organization Plugins API on the Claude platform defines both sets:

```
BetaPluginOwnerType = "organization" or "user"
BetaPluginReach = "contained" or "privileged" or "remote"
```

`BetaPluginOwnerType` has two values, `"organization"` and `"user"`. The related `BetaPluginOwner` type is likewise either `BetaPluginOwnerOrganization` or `BetaPluginOwnerUser`. `BetaPluginReach` has three values: `"contained"`, `"privileged"` and `"remote"`. Her owner column therefore needs two permitted strings and her reach column needs three, all in lowercase.